With only a handful of safety tips to search, the developer of a kayak-rental kiosk would rather not add heavy tooling. Tips and question are already vectors, and she just needs the closest tip.

Her vectors are embeddings, numerical representations of meaning, from Voyage AI by MongoDB, a third-party provider covered in Claude Platform's embeddings guide. NumPy alone ranks them in Python:

```python
import numpy as np
import voyageai

vo = voyageai.Client()
documents = ["Wear a life jacket at all times.", "Return paddles by sunset."]
query = "Do I need a flotation vest?"

doc_embds = vo.embed(documents, model="voyage-4", input_type="document").embeddings
query_embd = vo.embed([query], model="voyage-4", input_type="query").embeddings[0]

similarities = np.dot(doc_embds, query_embd)
retrieved_id = np.argmax(similarities)
print(documents[retrieved_id])
```

`np.dot` scores every tip against the question, and `np.argmax` returns the index of the highest score. Voyage AI normalizes its embeddings to length 1, so this dot product is the same as cosine similarity.